Two teams at a podcast network worked independently. One built the agent that plans episodes, the other built a helper agent that writes show notes, and each gave its agent its own instruction package called `style-guide`. The setup ran on self-hosted Claude Managed Agents 0.18.0, but on 0.20.0 no session can be created.

Those packages are skills, and 0.20.0 made skill names unique across an agent and its subagents (the agents it delegates to). When two different skills in that group share the same `name`, session creation fails.

The network can remove one of the skills, or rename one, for example to `show-notes-style`. A deployment that hasn't upgraded yet should compare the skill names of every agent and its subagents before the maintenance window.